**I'm new to Claude Cowork and most of my day is Zoom calls. Is there any way to get what happens in those meetings into Cowork?**

There is. On April 9, 2026, Zoom launched an MCP connector, an integration that brings meeting content directly into Claude Cowork. The Zoom connector delivers AI Companion meeting summaries and action items, alongside transcripts and smart recordings. Its purpose is to help teams use their conversations on Zoom to create agentic workflows in Cowork. To set it up, add Zoom from the connector directory in Claude's settings.